**What to check for `lookup`, `connection refused`, or `i/o timeout`**

`lookup`, `connection refused`, and `i/o timeout` share one fix when they appear in a mail error on a self-hosted Claude Managed Agents server. Verify the value of `mail.host`, verify the value of `mail.port`, and confirm that your server can reach that host and port directly. The server log and the `check-mail` command both show these messages. Restart the server once the cause is fixed.